# Worked Example: Base Case Returns with the returns-analysis Formulas

The returns-analysis skill in Anthropic's anthropics/financial-services repository defines MOIC (multiple on invested capital) as exit equity value divided by equity invested. IRR (internal rate of return) is the r that solves Equity Invested × (1 + r)^n = Exit Equity Value, adjusted for interim cash flows.

Take a hypothetical deal with no fees and no interim cash flows. Entry EBITDA is 100 at an 8x multiple, funded with 500 of debt and 300 of equity. After five years, EBITDA is 140, the exit multiple is 9x, and 200 of debt has been repaid. EV stands for enterprise value.

| Metric | Value |
|---|---|
| Entry EV | 800 |
| Equity invested | 300 |
| Exit EBITDA | 140 |
| Exit EV | 1,260 |
| Net debt at exit | 300 |
| Exit equity value | 960 |
| MOIC | 3.2x |
| IRR | about 26.2% |

These rows follow the skill's base case table, which also has a row for cash-on-cash.

The skill's three attribution formulas show where the gain came from:

- **Growth** = (Exit EBITDA − Entry EBITDA) × Exit Multiple / Equity = 40 × 9 / 300 = 1.20
- **Multiple** = (Exit Multiple − Entry Multiple) × Entry EBITDA / Equity = 1 × 100 / 300 ≈ 0.33
- **Leverage** = debt paydown over the hold period / Equity = 200 / 300 ≈ 0.67

Here the three parts sum to 2.20, the gain above the original 1.0x. The returns waterfall that the skill asks Claude to show has four components: EBITDA growth, multiple expansion or contraction, debt paydown, and fee/expense drag. The last is zero here only because fees were left out.